# Avoiding a duplicated message after an error

Resending the same message after a failure can put it into the conversation twice on a message thread (beta) in the Anthropic Go SDK, because the thread may already have stored it. When it has, try again with an empty `Send`:

```go
msg, err := thread.Send(ctx, anthropic.BetaMessageThreadSendParams{})
```

When it has not, repeat the original `Send` or `SendStreaming` call unchanged. The test is whether `thread.Messages()` became longer than it was before the failed call.